Structured outputs is a Claude API feature that guarantees Claude's responses conform to a schema. It comes in two forms. JSON outputs are for structured data responses, where the answer itself has to follow the schema. Strict tool use is for validated tool inputs, where the values that Claude passes to a tool are what must match.